**Worked example: a water tracker through a sign-out, an update, and a new phone**

Priya is on the Max plan, one of the three plans (Pro, Max, and Ultra) where home screen widgets made by Claude for Android are in beta. She asked Claude, "Make me a home screen widget that tracks my water," and she has a copy on her phone and another on her tablet.

Her session on the phone expires, and she signs back in to the same account ten days later. Because that is inside the 30-day window, the widget would usually come back by itself, and it does. Her earlier counts are missing. Had she waited 45 days, she would have needed to open the widget in Artifacts, tap "Allow" if it asked, and choose it again on the home screen.

Later the tablet's copy shows "Update Android System WebView." She updates that app in Google Play. The notice "Update the Claude app" is handled the same way.

When Priya moves to a new phone, the counts don't come along. Entries are stored only on the device where she entered them, so changing phones loses them.

She then considers clearing the widget off the tablet by opening its page, tapping the menu at the top, and tapping "Delete widget." That action would be permanent. It would delete the artifact, the entered data, and the copies on her other devices, and for a widget with a scheduled task it usually deletes the task, its past runs, and their chats. She drags the tablet's copy to Remove instead.